The Creative Commons Attribution 4.0 International license covers the documentation of the Model Context Protocol (MCP) project, and its text is at https://creativecommons.org/licenses/by/4.0. Specifications are excluded from this documentation license. MCP specifications, like MCP code, are released under the Apache License, Version 2.0, unless the Core Maintainers approve another open license as an exception.